`Cloud gateway <address> refused managed settings for this account (403): Claude Code may not be enabled for your organization` is shown when Claude Code exits at start or right after sign-in to Claude for Government (early access). The likely cause is that the **Claude Code** switch is off at a level that applies to the user: tenant, organization, or directory group. Turn it on under Product availability at that level, then have the user start Claude Code again. At the tenant level, **Reset to default** is an alternative that lets each organization's own switch decide.